Reachability and trust are what a self-hosted Claude Managed Agents server needs from its mail server. It has to have a direct route there, on port 587 unless you pick a different port with `mail.port`. It also has to trust the certificate that the SMTP server presents, and the connection has to use STARTTLS. A company-issued certificate is workable: add your certificate authority to what the Managed Agents server trusts, then restart it.